**Case study: cutting a system prompt to lower latency**

A team was hill-climbing a Claude-powered order-lookup assistant, rerunning a fixed eval after each change. For this round the analyzer subagent's prompt set three terms. The target was latency, with lower being better. Answer accuracy was the guardrail metric that could not regress. The tool schemas were on the off-limits list.

The analyzer found that the slow train cases shared one habit, repeated confirmation lookups, and traced it to a "double-check" paragraph plus two reminders elsewhere in the prompt. It proposed removing all three.

One engineer asked whether this was three changes. It was one: a single hypothesis about why cases were slow, delivered as one patch, to be kept or reverted whole. The number of places edited does not matter. The analyzer had also noticed an unrelated date-format bug and left it out, since unrelated fixes share a round only in the breadth pass, which exists for gaps that are each too small to measure alone.

The first draft listed only the cases that should speed up. The team sent it back. Transcripts showed the extra lookups that the paragraph caused, but they could not show mistakes it had silently prevented. The revision named four train cases with ambiguous order numbers as likely regressions.

Because the full viewer had built the report, each named case carried a link that opened its exact variant and rep:

```
report.html#tab=transcript&ex=order_112&cmp=v1&rrep=2
```

That link format does not apply to a `report.html` built any other way.